Elena maintains a nightly export of her company's Claude activity. She notices that it no longer contains new research work, although the scientists are busy. Her job pulls only sessions from the standalone Claude Science desktop app, which has closed.

Claude Science (beta), the set of scientific research tools, has moved into Claude, where members use it in chat. On Enterprise plans with the Compliance API turned on, an organization can retrieve members' Claude Science chats through the same chat endpoints as other chats in Claude.

The fix is to add the Compliance API's chat endpoints to the export, so that it also includes Claude Science chats from Claude. Elena should review what chat messages do not return, since these endpoints leave some things out. For Cowork sessions, she looks at retrieving session transcripts.